## Design note: adding `iss` validation to an MCP SDK without breaking callers

SEP-2468, "Recommend Issuer (iss) Parameter in MCP Auth Responses", is a Final Standards Track proposal for the Model Context Protocol (MCP), created 2026-03-25. It records the design as accepted; later protocol changes appear in the current specification instead. The `iss` parameter identifies which authorization server produced an authorization response.

**Wire format.** The parameter is additive on the wire. A response gains one more parameter, and existing fields such as `code` do not change.

**Public API.** The host application receives the redirect, so it has to hand `iss` to the SDK. SDKs are expected to widen their authorization callback signatures additively, and an optional `iss` argument is the example the proposal gives. With that approach, call sites written before the change still compile.

**Two properties the implementation must have.** The protection rests on ordering and on strictness:

1. The client establishes the expected issuer *before* it redirects the user to the authorization server.
2. The received `iss` is checked against the expected issuer with an exact simple string comparison.

If the check fails, the client must treat the response as invalid and abort the authorization flow.

**Prior art.** Two reference implementations accompany the proposal:

| SDK | Repository | Pull request |
| - | - | - |
| MCP Go SDK | modelcontextprotocol/go-sdk | #859 |
| MCP TypeScript SDK | modelcontextprotocol/typescript-sdk | #1957 |

Maintainers adding this behavior to an SDK can read either pull request as a model.